A domain flagged as spam suffers damage that lasts months and reaches the business owner's real customer email too. Sending at volume to inferred addresses, meaning addresses constructed from a pattern rather than confirmed, is how that flagging happens, according to the output template of the lead-finder skill in Anthropic's Small Business plugin. To let the outreach step handle them differently, the skill marks those contacts with the confidence level "inferred".